Whenever Daniel, a data scientist at a logistics firm, tweaks his document search, he reruns a script three times for different result counts and pastes the numbers into a spreadsheet.

The Claude Cookbook contextual retrieval guide (September 13, 2024) includes a Python helper, `evaluate_and_display`, that does this in one call. It takes a database object, either the guide's `VectorDB` or its `ContextualVectorDB` class, and the path to a JSONL evaluation set. It evaluates each value in `k_values`, which defaults to `[5, 10, 20]`, and prints a table of Pass@k, the rate at which the expected chunks appear in the top k results.

```python
results = evaluate_and_display(
    base_db, "data/evaluation_set.jsonl", k_values=[5, 10, 20], db_name="Baseline RAG"
)
```

Here `base_db` is a loaded `VectorDB`, and the optional `db_name` labels the printout. The helper also returns a dictionary mapping each k to its results, which Daniel can keep for comparing runs.